Many teams are working toward an agent that grasps a user's high-level goals and acts for them, and Anthropic says keeping all that the agent has learned in a single context helps with that end state. The related shift, which Anthropic names as the biggest difference from an orchestrator-and-specialists setup, is that whichever model drafts the plan also carries it out. It writes the plan in context on turn one, updates it as results come in, and can alter it mid-turn. Both properties belong to the single agent loop described in "Building agents: When to fold subagents into your main agent loop."